# Worked example: finding the field a gateway drops from Claude Code auto mode requests

An operator tests a Claude Code auto mode session through her company's LLM gateway. The **Auto mode server** row in `/status`, which reports on auto mode's server-side checks, reads `Enabled` at startup. After Claude's first reply it reads `Not reaching this session`. A change to `Disabled` would call for the same next step: comparing a logged request on both sides of the gateway.

She opens the gateway logs for that session and looks for the earliest request that arrived with a `safeguards` field. Later requests are a poor choice, because a session can stop sending the field once a failure has occurred.

With that request and its response in hand, from the client side and the upstream side, she checks four items that must pass through unchanged:

- In the request, the `safeguards` field and the `dangerous-tool-use-2026-09-03` beta value.
- In a streaming response, `delta.safeguard_results` inside the final `message_delta` event.
- In a non-streaming response, the top-level `safeguard_results` field.
- The `tool_use` IDs in the response.

Suppose the beta value is present coming in and absent going out. The fix is to forward it. Suppose instead that the request is intact but the upstream's own response lacks `safeguard_results`. Then she confirms that the route terminates at a Claude model in a format the upstream accepts, keeping in mind that the checks may not yet have reached that platform.

If `/status` also shows a **Proxy** row and that proxy inspects HTTPS traffic, it can remove needed fields too. She asks its owner to run the same before-and-after comparison at the proxy.